**Q: Is there a way to get the list of Claude models from inside Terraform?**

Yes. The Anthropic Terraform provider includes a data source named `anthropic_models`, which returns Claude models in a read-only attribute called `items`. It accepts two arguments, both optional: `max_items` caps how many entries are fetched, and `model_lifecycle` filters by lifecycle stage.

```hcl
data "anthropic_models" "catalog" {
  max_items       = 10
  model_lifecycle = ["active"]
}
```

Install the provider with `source = "anthropics/anthropic"`, which is its only official source address. A provider runs with access to your Anthropic credentials, so one installed from any other address could read them. The provider is public beta, pre-release software, and later releases may bring breaking changes that require configuration updates.